"A project that would have taken a week is now feasible in a day, and often at a higher quality because Claude holds the organisational context I've built up over months." The person quoted argued that hours saved is an incomplete measure of Claude's value, adding: "I'm delivering projects now that I've always wanted to do but never had the capacity for." These remarks, from a Claude case study, belong to Devan Seamans, YMCA South Australia's Head of Marketing and Technology.